Outbound access from the Kubernetes pod of Claude Code's self-hosted Agent Proxy should be left open, with blocks on the address ranges that sessions don't need. If you need an allowlist instead, include the proxy's documented outbound paths, but without `claude.ai` and `downloads.claude.ai`. One more case applies to a pod that has its own cloud identity: the endpoint that serves that identity's credentials must stay reachable from the pod.